An analyst studying startups built on other companies' AI models asks a common question: where does such a startup put its own effort, and what does it leave to the model provider?

Lex, an AI-powered writing platform that uses Claude, gave a direct answer in Anthropic's case study. Founder Nathan Baschez said, "We're focused on improving our application layer, while Anthropic is focused on developing even better models for us to use." The application layer is the product that Lex builds on top of the model.

In its forward-looking part, the case study said Baschez and his team were focused on refining the user experience. They were creating an interface for writers to compare versions, collaborate with AI, and navigate complex writing projects with ease. The case study said this approach lets Lex play to its strengths while drawing on Anthropic's AI expertise.